Oluwaseun has pushed settings to a pilot group and wants evidence that a laptop really picked them up, instead of relying on a user saying that it looks fine.

Claude Desktop on third-party (3P), the Claude Desktop app configured for third-party inference, can produce a diagnostic report for this. On any configured device, he opens the app, chooses **Help → Troubleshooting → Generate Diagnostic Report**, and clicks **Export to file**. Three files in the resulting `.zip` answer his questions:

* `managed-config.txt` tells him where the configuration came from and gives each key's configured or default value. Secret values are redacted, and whatever the app couldn't parse is listed under `Parse errors`.
* `provider-status.txt` reports whether the provider settings are complete and valid.
* `deployment-mode.txt` says whether the app is running in third-party mode.